Limiting access to only what each team or workflow needs is a goal stated on the Claude marketplace page for the Contentful MCP plugin. The method it describes is to configure, for one Contentful environment at a time, which tools are exposed to AI clients. In the Contentful Remote MCP App, the feature that does this is named Per-Space MCP Permissions.